A user of an MCP client should get the chance to look at a model's generated response before a server receives it. The Model Context Protocol (version 2026-07-28) describes this as keeping a human in the loop: the client tells the user that a sampled message is ready, and the user chooses whether to let the server see it. The message under review is the `CreateMessageResult` that answers the server's `sampling/createMessage` request, a type deprecated as of that protocol version.